A developer running a warehouse inventory agent on Claude Fable 5.2 keeps rewriting the prompt to make runs faster and cheaper. The agent still makes many lookups per question, and turns run long.

The prompt is one control, and the effort level is another. With Claude Fable 5.2, effort sets four things: how much the model thinks, how many tool calls it makes, how long a turn takes, and how many tokens it uses. The lookups, the wait and the token count in this agent all fall under it.

Five levels are available: `low`, `medium`, `high`, `xhigh`, and `max`. On the Claude API the default for Claude Fable 5.2 is `high`. The developer should tune effort alongside the prompt, running the inventory evals at a lower `effort` value with the current prompt and comparing accuracy, tool calls, time and tokens.